Where your integration runs determines how you request a link that sends an end customer to Anthropic's Verification Portal for their user profile. On Claude Platform on AWS, send the beta header and leave out the body:

```
POST /v1/user_profiles/{id}/enrollment_url
anthropic-beta: user-profiles-2026-08-18
```

The standard request does have a body, in which `action.type` is `enroll_end_user`, and it goes to `POST /v1/user_profiles/{id}/action_urls`. In both cases you read the enrollment link from `url` and the time it stops working from `expires_at`.